**I've always checked the stop reason to decide when to run Claude's tools. Any reason to do it differently?**

Yes: check the content blocks instead. A Messages API turn can emit a complete tool call and then hit the token cap set by `max_tokens`. A loop keyed on `stop_reason` could skip that call, while a loop keyed on the presence of `tool_use` blocks still executes it and returns its result. The Claude Cookbook's hand-written Python loop for its image zoom tool does it this way:

```python
tool_calls = [block for block in response.content if block.type == "tool_use"]
if tool_calls:
    messages.append({"role": "assistant", "content": response.content})
    # execute each call, append the tool results, then continue
```

A turn that is cut off mid-call can also leave a malformed call, such as one missing a coordinate, so return an error result for invalid arguments.